A reporting tool for a Claude Enterprise organization might read adoption data, read token usage and cost, and also call the Admin API endpoints for members and invites. The last job requires Enterprise Admin API key scopes other than `read:analytics`. The first two jobs use the Claude Enterprise Analytics API and the Usage and Cost Analytics API, and both accept an Enterprise Admin API key scoped to `read:analytics`, known as an Analytics API key.